**Can I overwrite a single traces folder every round of hill-climbing? Keeping all of them feels like clutter.**

Keep them. When you hill-climb a Claude app on an eval, the analyzer, which reads the train transcripts and proposes the next change, works from the `traces/` directories between rounds. Each round has its own directory, with a separate file for every rep (repeated run of a case).

That history lets the analyzer compare the same case across versions. By round 3 it can diff these two files:

```
baseline/traces/case_17_rep0.json
v2/traces/case_17_rep0.json
```

The diff shows precisely which behavior changed between the starting point and `v2`. Overwriting one folder would remove the earlier side of that comparison.